Five named steps make up the scale that the Claude API uses to set token spending on a response. At the top is `max`, with `xhigh` directly below it, followed by `high`, `medium` and finally `low` at the bottom. These are the values of the effort setting in the Messages API. A given Claude model may lack the upper two, since support for levels varies from model to model.